**Two lookup lists, wrong document**

*We store user-supplied results in one list and tool-returned results in another, then look up `search_result_index` in whichever list seems right. After a tool call, the lookups miss. What are we getting wrong? Claude Messages API.*

The two lists are the problem. `search_result_index`, a field of each `search_result_location` citation, is a single 0-based count over the entire request. Every `search_result` block gets the next number in order of appearance, across all messages and tool results, whichever way it was delivered. Tool-returned results have no numbering of their own.

Suppose a user message carries two results and a later tool result returns three. The first pair is 0 and 1, and the tool's results are 2, 3 and 4. Build one flat list in request order and index into that.